# Worked example: Claude apps gateway with Microsoft Entra, a certificate, and ADFS federation

A company registers the Claude apps gateway in Microsoft Entra with a certificate credential. During login, the browser is redirected through an ADFS host. The `oidc` block of `gateway.yaml` ends up as follows.

```yaml
oidc:
  issuer: ${OIDC_ISSUER}
  client_id: ${OIDC_CLIENT_ID}
  token_endpoint_auth_method: private_key_jwt
  client_assertion:
    private_key_pem: ${IDP_CLIENT_KEY}
    certificate_pem: ${IDP_CLIENT_CERT}
  email_claim: [email, upn]
  extra_auth_params:
    domain_hint: example.com
  form_action_origins:
    - https://adfs.example.com
```

`issuer` and `client_id` are mandatory, and the issuer must serve discovery at `/.well-known/openid-configuration`. No `client_secret` appears, because `private_key_jwt` is the one method under which it is left out. That method calls for the `client_assertion` block and v2.1.284 or later. Without the method line, the gateway would choose `client_secret_basic` or `client_secret_post` from what the provider advertises.

The list in `email_claim` is a set of fallback keys, and the first one present wins. The default is `email`, but some providers, ADFS among them, emit `upn`. A single flat key or a JSON Pointer is also valid.

`domain_hint`, which some Entra tenants use, is passed verbatim on the authorization request. `extra_auth_params` carries `acr_values` for step-up flows the same way, but it cannot override `state`, `nonce`, `redirect_uri`, PKCE, `scope`, `response_type`, `response_mode`, or `client_id`.

The ADFS origin is listed for the gateway's `/device` page. Its `Content-Security-Policy: form-action` directive already allows `'self'` and the discovered `authorization_endpoint` origin, yet Chrome enforces the directive against the whole redirect chain, so every origin that the request may redirect through belongs in `form_action_origins`.